**Corresponding Source (GPLv3, object code form)**

"Corresponding Source" is a term defined in the GNU General Public License v3.0 (GPLv3), which the THIRD_PARTY_NOTICES.md file of Anthropic's anthropics/skills repository reproduces as the license for FFmpeg 7.0.2. For a work in object code form, meaning any non-source form, it is all the source code needed to generate, install, run (for an executable work) and modify the work, including scripts that control those activities. The definition leaves out the work's System Libraries. It also leaves out general-purpose tools or generally available free programs that are used unmodified in those activities and are not part of the work.